The Helm charts `cma-server` and `cma-sandboxes` together run the whole self-hosted Claude Managed Agents stack on a Kubernetes cluster. Both come inside the release archive. The first lands in the namespace `cma-server`, and the second, despite its name, lands in a namespace called just `cma`. Neither chart contains PostgreSQL, so the database is something you run separately and point the server at.